**Q: Creating a session on one of our Bedrock agents fails with a 400 that seems related to the role. I didn't even pass a role, and the session should take the agent's own. The agent's details look fine. What could it be?**

One possible cause is a list of allowed roles on the agent. In Claude Managed Agents on Amazon Bedrock (beta API), an agent can have such a list, and no response shows it, so you won't see it by inspecting the agent. When the list exists, the IAM role that the session runs as must be in it, or `POST /anthropic/v1/sessions` fails with a 400 error. That check also applies when the session takes the agent's role.

If that is what happened, use a new agent, which has no list.